An archived classic project in claude.ai may have a successor with a different ID. In that situation two IDs exist, the archived project's and the newer project's, and both are usable with the beta project tag endpoints. The successor lives in the new projects experience and is called the upgraded project, created by the same upgrade that archived the classic one.